The Smartling MCP server, the plugin that brings Smartling's translation and localization tools into an AI assistant, has seven tools. Its Claude marketplace listing gives their names, each of which begins with the prefix `smartling_`:

```
smartling_execute_read_only_tool
smartling_execute_write_tool
smartling_get_tools_definition
smartling_list_skills
smartling_list_tools
smartling_load_skill
smartling_search_tools
```